Which material deserves close reading, which entries get merged or dropped, and what structure the new store takes can all be influenced with one piece of text when agent memory is rebuilt in Claude Managed Agents. The text is not confined to a single stage; it holds throughout the pipeline. It is passed as `instructions` when creating a dream (research preview on the Claude API), as the last argument of this Python call shows:

```python
dream = client.beta.dreams.create(
    inputs=[
        {"type": "memory_store", "memory_store_id": store_id},
        {"type": "sessions", "session_ids": [session_a, session_b]},
    ],
    model="claude-opus-5-6",
    instructions="Focus on coding-style preferences; ignore one-off debugging notes.",
)
```